**Order of operations for replacing an EFS bucket**

Leave the old bucket attached while you prepare its replacement, since detaching it first can send new Sealed Safety Data to Anthropic-managed storage. With customer-owned storage for Enterprise Frontier Safeguards (beta), the Admin API sequence begins with registering the new Amazon S3 bucket and activating it. Next comes the attach request, carrying the new bucket's ID in `inference_data_privacy.safeguards_storage`. One more field may need the new ID within that request: when the workspace also sends Transcripts and Safety Cases to the old bucket, update `transcripts_storage`.